# Worked example: a competitor-pricing report with Managed Agents outcomes

A developer wants Claude Managed Agents to produce one report of current competitor prices, using the beta methods of the TypeScript SDK. Because the result is a single checkable file, the session starts with a `user.define_outcome` event. The harness will grade each draft against a rubric, and the agent revises until it passes.

First comes web access. Prices must be read live, so the agent's `web_search` and `web_fetch` tools are both set to `enabled: true`. The environment uses `limited` networking, where those tools reach nothing outside `allowed_hosts`. The developer therefore lists the competitors' sites there, since with none listed the tools would return no results. Those hosts become open to the sandbox as well.

Next is the rubric, written as a Markdown list in which each line can be verified:

```typescript
const STARTER_RUBRIC = `# Report rubric - starter, tune the criteria
- Output is a single \`report.md\` in /mnt/session/outputs/
- Every claim cites a source URL
- Includes a summary table with one row per competitor
- Prices are current as of the run date and each row says where it was read from
- No placeholder text, TODOs, or empty sections remain
`;

await client.beta.sessions.events.send(session.id, {
  events: [
    {
      type: "user.define_outcome",
      description: "Write a competitor-pricing report as report.md",
      rubric: { type: "text", content: STARTER_RUBRIC },
      max_iterations: 5,
    },
  ],
});
```

The `description` states the task, and `rubric` wraps the Markdown string as `type: "text"`. Setting `max_iterations` to 5 raises the optional limit above its default of 3. The developer could go as high as 20.